Claude Opus 5.6 and its legacy predecessor, Claude Opus 5.5, share five headline specifications. Each has a 1M-token context window, 128K max output on the synchronous Messages API, base prices of $4 input and $20 output per million tokens, always-on adaptive thinking, and `medium` default effort on the Claude API. Knowledge cutoff is where they part: October 2026 for Claude Opus 5.6, June 2026 for Claude Opus 5.5.